**Decision guide: where a startup can add Claude Tag first**

"Which channels should I add Claude to first?" is one of the most frequent questions from startup teams new to Claude Tag, which brings Claude into Slack channels. Michael Segner and Jacqueline Wibowo addressed it in The Claude Tag guide for startups, which Anthropic published on November 13, 2026, after conversations with eight high-growth startups.

**Broad or narrow?** Both approaches appeared among Kikoff, NavigateAI, Campfire, Flagler Health, Moritz, Orderful, Valence and Descript. Some put Claude in nearly every channel, and others concentrated on one or two use cases. The five uses compared were on call, thread to PR, company brain, self-serve data and routine reporting.

**If alerts are noisy, consider triage.** The guide says triage is usually the first task handed to Claude, since Sentry errors, Datadog alerts, customer bug reports and support requests interrupt constantly. With Claude as first responder, the first pass is often complete before the on-call engineer opens their laptop. Example channels are #on-call, #alerts-ci, #deploy-watch and #support-escalations. Example connectors are GitHub, GitLab, Sentry, dbt, PagerDuty, Linear, Datadog, Jira, Grafana and incident.io. Suggested threads and routines are incident response, a morning incident digest, a Monday on-call handoff, a daily health summary and an hourly incident recap.

**Match the channel to the problem.** Kikoff, a fintech startup helping consumers build credit, solve liquidity needs and achieve financial security, shows one mapping:

| Problem | Kikoff channel | Claude's role |
|---|---|---|
| Releases | #deploys | Decides what to watch, flags breakage |
| Failed builds | #alerts-ci | Finds why, proposes a draft pull request |
| Sentry exceptions and crashes | #alerts-sentry-backend | First pass |
| Employee dogfooding reports | #dog-fooding | Investigates, tags the right owner |
| Support tickets | #support | First pass |